**Why HTTP 200 does not prove that an external key works**

An HTTP 200 from a key validation call in the Claude API shows only that the validation operation ran to completion. A failed validation gets the same code as a successful one. To learn whether the key works, a caller reads `status` in the response body, which can say `"failure"` in a 200 reply. This is the behavior of Validate External Key, a beta organization endpoint:

```
POST /v1/organizations/external_keys/{external_key_id}/validate
```